In background compaction, a beta on the Claude API where the summary is written while the conversation continues, the block replaces only what the request contained. Take a request sent with messages 1 through 5. While it runs, messages 6, 7 and 8 are appended. After the swap, the history reads: compaction block, message 6, message 7, message 8. The regular compaction loop behaves differently, since there the returned message replaces the entire history.